`tool_use_id` on a streamed `web_fetch_tool_result` block repeats the `id` of the `server_tool_use` block that made the web fetch call, for example `srvtoolu_xyz789`. In a Claude Messages API stream, the result block arrives in its `content_block_start` event with the content already inside: a `web_fetch_result` holding the `url` and a `document` block.

```sse
event: content_block_start
data: {"type": "content_block_start", "index": 2, "content_block": {"type": "web_fetch_tool_result", "tool_use_id": "srvtoolu_xyz789", "content": {"type": "web_fetch_result", "url": "https://example.com/article", "content": {"type": "document", "source": {"type": "text", "media_type": "text/plain", "data": "Article content..."}}}}}
```